**Q: I'm new to equity research, and I keep hearing that a good preview shows both the optimistic and the pessimistic view of a stock. Does the S&P Global plugin's earnings preview skill gather that, and how?**

It does, with two Kensho Grounding `search` queries. The `earnings-preview-single` skill, in Anthropic's `anthropics/financial-services` repository, has Claude run "[TICKER] analyst ratings price target upgrades downgrades" and record recent upgrades and downgrades, the price target range, and summaries of the bull and bear theses. It also has Claude run "[TICKER] risks bear case concerns investors" and record key debates, bear arguments and swing factors for the upcoming print, meaning the next earnings release. Claude appends each search's results to `/tmp/earnings-preview/kensho-findings.txt` immediately.